The StockPilot weekly-report skill in Anthropic's anthropics/cwc-workshops repository separates four report cadences by the phrasing that triggers them. Daily is triggered by "run the check" or "the sweep". Weekly, on Monday, is triggered by "the report" or "weekly review". Monthly is triggered by "supplier review". Anything else is Ad hoc and is scoped to what was asked. When a request doesn't say which cadence it wants, the skill tells Claude to infer it from the wording.